The results sheet for a Claude-powered locksmith-training assistant has a single column, pass or fail, and the failures are a jumble. Some answers were wrong, some requests were declined, some runs were cut off by the test rig, and some ran out of time.

When hill-climbing on an eval (tuning a Claude app in rounds against fixed cases), record a failure class for each attempt, chosen from four:

- refusal
- harness-or-serving error
- timeout
- genuine failure

The separation matters because a safety refusal is not a capability failure, and averaging refusals into the score blurs the two. The assistant's developer reports refusal-zeros apart from capability-zeros. An attempt killed by the harness, the code that runs the eval, belongs to neither group. With the classes recorded, she can see how many zeros reflect an actual lack of capability.